**Q: Terminal user. Claude Code's auto mode blocked something earlier in my session. How do I approve it after the fact?**

Use the **Recently blocked** tab, which lists actions that auto mode's classifier stopped. The steps in the Claude Code terminal are:

1. Run `/permissions` and select the **Recently blocked** tab.
2. Highlight the action's row and read its command or input, which appears below the list.
3. Press `r` to approve the action and let Claude retry it.
4. Press `Esc`, which closes the dialog and applies your approval.

This approval doesn't add a permission rule. In auto mode the retried action is checked again, so another block is possible.